An engineering manager at an insurance company must pick how his team's production scheduling tool will talk to Zoom. The tool mostly creates, reads, updates and deletes records, and nobody on the team has written a GraphQL query. The Zoom plugin's GraphQL reference would send him to the Zoom REST API.

Its list of reasons to prefer REST over Zoom's GraphQL API has five entries. REST is the choice when a project needs access to all 600+ endpoints, because GraphQL coverage is incomplete; for simple CRUD (create, read, update, delete) applications; when HTTP caching is required; when the team is unfamiliar with GraphQL; and when production stability is critical, since GraphQL is still beta. His project meets three of those conditions: simple CRUD, an unfamiliar team and a production system.